HTTP 413 from the Claude API means a request exceeded the size limit. For Swift apps on the beta Claude for Foundation Models package (OS 27 betas), that response, along with any invalid request whose message includes the word `context`, surfaces as `LanguageModelError.contextSizeExceeded`. Matching on that case misses the usual error for an overlong prompt, which comes through with the other API errors as a non-public type whose `localizedDescription` carries the API's message.